**Can someone show me a sample Claude Academy enrollment from the Admin API? Also, could one person have two for the same course?**

No, a member has at most one enrollment in each course. An enrollment object has nine top-level fields: `type` (`academy_enrollment`), `id`, `actor`, `course_id`, `course_title`, `status`, `created_at`, `updated_at` and `badge_issued_at`. Its times are in UTC. This one belongs to a member who hasn't completed the course:

```json
{
  "type": "academy_enrollment",
  "id": "acen_01JABCDEFGHXYZ",
  "actor": {
    "type": "user_actor",
    "user_id": "user_01J3K4L5M6N7P8",
    "email_address": "sam@example.com"
  },
  "course_id": "acco_tk9do23ky8ac",
  "course_title": "Claude Code 101",
  "status": {
    "type": "in_progress"
  },
  "created_at": "2026-10-03T16:20:00Z",
  "updated_at": "2026-10-04T09:12:30.500000Z",
  "badge_issued_at": null
}
```

The `id` identifies the enrollment itself, while `course_id` identifies the course.